A status board for a property-management platform colors a security control green whenever today's results list no problem for it. One control has logged sign-offs but is absent from the results, and it shows green.

The Compliance API's daily Security posture check rules this out. When a stored attestation activity names a control that has no entry in the Security posture endpoint response, there is nothing to compare. The board reports the control as not in the response, never as Passed (`passed`).

A second set-aside rule covers entries that are present but cannot be compared. Skip any entry whose `status` is `descriptive`, `not_applicable`, or `not_evaluated`. A run on which the entry is `not_evaluated` also does not count for that control, so the board's run counters should leave it out.